Each common medical coding task maps to one of six tools in Claude's ICD-10 connector. Finding a code from a description or prefix is the job of `search_codes`, and reading the details of a known code is the job of `lookup_code`. Confirming that a code is billable calls for `validate_code`. A full code family comes from `get_hierarchy`, diagnosis chapters and categories come from `get_by_category`, and ICD-10-PCS procedures for one anatomical system come from `get_by_body_system`.